One request to the Claude API can carry standing instructions, a thinking mode and an effort level together. In Rust, each of these is a further call inserted into the parameter chain before it is built:

```rust
let params = MessageCreateParams::builder()
    .model(Model::ClaudeOpus5_6)
    .max_tokens(1024)
    .messages([MessageParam::user("Explain ownership in Rust.")])
    .system("Be brief.")
    .thinking(ThinkingConfigAdaptive::new())
    .output_config(OutputConfig::new().effort(EffortLevel::High))
    .build();
```

The instructions are the system prompt, passed to `.system()`. Adaptive thinking is a `ThinkingConfigAdaptive` value given to `.thinking()`. High effort is `EffortLevel::High`, wrapped in an `OutputConfig` for `.output_config()`. These names belong to the beta Anthropic Rust SDK.